# Design Note: How MCP Charters and Their Template Change

The Model Context Protocol (MCP) community separates material that is common to all working groups and interest groups from material that belongs to one group. The two layers are changed through different processes.

**The shared layer.** The group charter template and the rules in "Working Groups and Interest Groups" are common to every group. SEP-2149, a Specification Enhancement Proposal (SEP), adopted the template. Altering the template or those rules takes a Process SEP.

**The per-group layer.** A charter is the document in which one group states its mission, scope, leadership, membership and operations, and nothing more. It leaves the shared rules out because they apply to every group already.

**How a charter enters and evolves.** A new charter arrives as a pull request, which an MCP Core Maintainer reviews as outlined in the "Amending or retiring a group" requirements. Later edits to the charter follow "Amending or retiring a group" as well, and each one adds a row to the charter's Changelog.

| Change | Route |
|---|---|
| Edit the charter template | Process SEP |
| Edit the rules in "Working Groups and Interest Groups" | Process SEP |
| Submit a new charter | Pull request reviewed by a Core Maintainer |
| Edit an existing charter | "Amending or retiring a group", plus a Changelog row |

A group that wants to reword its scope therefore amends its charter, whereas someone who wants the template itself to be different needs a Process SEP.